**Questions and answers on agent workflow patterns**

These answers reflect Anthropic's article "Common workflow patterns for AI agents—and when to use them" (March 5, 2026), which describes sequential, parallel and evaluator-optimizer workflows.

*Does every agent task need a workflow?*
No. If a single agent can handle the task effectively, Anthropic says not to use workflows at all.

*What points toward each pattern?*
Clear sequential dependencies call for a sequential workflow, which runs steps in a fixed order. A parallel workflow is worth considering when subtasks can be processed independently and simultaneously and faster completion would help. An evaluator-optimizer pattern, where one agent's output is critiqued by another and then revised, is worth considering when iterative refinement improves quality meaningfully.

*Why does evaluator-optimizer use two agents?*
Anthropic's view is that generating and evaluating are different cognitive tasks. Splitting them allows specialization, with the generator concentrating on producing content and the evaluator on applying consistent quality criteria.

*When should that loop be skipped?*
Anthropic advises skipping it when the first attempt is already good enough, when a real-time application needs immediate responses, when the job is simple and routine like basic classification, when criteria are too subjective for an AI evaluator to apply consistently, or when resource constraints outweigh quality improvements. If a deterministic tool exists, such as a linter for code style, that tool should be used instead.

*Does an early choice lock the design in?*
Anthropic says the patterns provide clear upgrade paths as requirements change. Parallel processing can be added to a sequential workflow at bottleneck stages, and evaluation can be added to an agentic approach when quality standards tighten. Complete rewrites aren't needed because the patterns are modular.